A member of a Claude Enterprise organization can have a plugin of their own and share it with others. Finding out who received it takes one read request in the Plugins API, and viewing is all the API allows here, because this data cannot be modified through it. The resource is called shares, and the request is `GET /v1/organizations/plugins/{plugin_id}/shares`, with the member's plugin identified by `{plugin_id}`.